# The UI half of an MCP App

An MCP App is an interactive interface that a Model Context Protocol server supplies and that a host, the application connected to the server, renders. The example here displays the server's current time. Its UI has two files: an HTML page, `mcp-app.html`, and a TypeScript module, `src/mcp-app.ts`.

The page holds the markup and pulls in the module with a `type="module"` script tag:

```html
<!-- mcp-app.html -->
<!DOCTYPE html>
<html lang="en">
  <head>
    <meta charset="UTF-8" />
    <title>Get Time App</title>
  </head>
  <body>
    <p>
      <strong>Server Time:</strong>
      <code id="server-time">Loading...</code>
    </p>
    <button id="get-time-btn">Get Server Time</button>
    <script type="module" src="/src/mcp-app.ts"></script>
  </body>
</html>
```

Communication with the host belongs to the module, and it goes through the `App` class. That class comes from the `@modelcontextprotocol/ext-apps` package, and its constructor takes an object with a name and a version:

```typescript
// src/mcp-app.ts
import { App } from "@modelcontextprotocol/ext-apps";

const app = new App({ name: "Get Time App", version: "1.0.0" });

app.connect();
```

The last line opens the link to the host. `app.connect()` is meant to run a single time, when the app initializes.

Three members of `App` carry the basic pattern. `connect()` establishes the channel, the `ontoolresult` callback receives tool results that the host pushes in, and `callServerTool()` lets the UI invoke tools on the server. The class does more than that: it also has methods for logging, for opening URLs, and for updating the model's context with structured data from the app. The full reference for those methods is at https://apps.extensions.modelcontextprotocol.io/api/.